The `files-api-2025-04-14` beta header affects both file objects and uploads in the Claude Files API. When it is sent, file objects do not return `expires_at`, the expiration timestamp, and `Content-Type` is required on the uploaded file part. When it is absent, `expires_at` is always present, with `null` for a file that has no expiration, and `Content-Type` becomes optional because the type is detected when omitted.